**Low-balance alerts**

Low-balance alerts in Claude for Government are emails sent when a billing account's balance runs low. A billing account is the pool of dollar credit that Anthropic sets up for a tenant and that organizations draw from. The alerts are addressed to an organization's owners. If the organization has no owners, they are emailed to tenant administrators instead.